**Q: So if a former champion lands at a company that's already our customer, the skill points to the account owner rather than suggesting I reach out?**

Yes. In the Common Room plugin's contact-research skill, when a champion has changed jobs and the new company is a customer or has an open opportunity, Claude is told to tell that company's owner instead of offering outreach. The other branch applies when the new company is neither a customer nor attached to an open opportunity. In that case, and only if the move is worth acting on, Claude offers outreach through the compose-outreach skill or enrollment through the contact-actions skill.